During a pairing session on a tide-table Q&A agent, two developers disagree about when it is safe to create the first session. One is watching logs scroll by, and the other wants a yes-or-no answer.

A self-hosted Claude Managed Agents server run with Docker Compose gives each of them a signal:

```bash
docker compose up --build -d
docker compose logs -f cma-server
curl -s http://127.0.0.1:8400/cma-server/readyz
```

In the log, the line to wait for contains `msg="cma-server listening"`; Ctrl+C then stops following the log. The `readyz` endpoint supplies the direct answer, `"status":"ready"`.

Right after start, `readyz` can return `"status":"degraded"` for a few seconds while the server's first checks run, so they ask again shortly. If it stays `degraded`, or answers `"status":"not_ready"`, waiting is over and troubleshooting begins.